The `k12-lesson-plan-creation` skill, included with Claude for Teachers, sets three non-negotiables for English language arts lessons in grades 3–5. First, all students get complex text, and access to it is scaffolded through re-reading, discussion and vocabulary, never through an easier substitute. Second, the questions are text-dependent only. Third, students write before speaking in every discussion the lesson contains.